A finance lecturer preparing a tutorial has a lump sum for everything a company earns after year five. He must bring that sum back to today and is unsure which exponent to use, since his yearly cash flows are timed at the middle of each year.

The lump sum is the terminal value. Anthropic's dcf-model skill, which directs Claude's discounted cash flow work and lives in the model-builder plugin of the anthropics/financial-services GitHub repository, discounts it at WACC, the weighted average cost of capital:

```
PV of Terminal Value = Terminal Value / (1 + WACC)^Final Period
```

PV stands for present value. The final period has to account for timing. For a 5-year model with the mid-year convention, which assumes that cash flows occur mid-year, the skill uses a period of 4.5. That is the same period applied to the fifth year's cash flow in the sequence 0.5, 1.5, 2.5, 3.5, 4.5.